Did the prompt file get inlined, or was only its path sent? A developer creating an agent for a sourdough-baking course can't tell from the command alone, and he assumes that a trace would show just header lines.

The `--debug` flag of the `ant` CLI shows more than that. For the request sent and for the response received, it prints both the headers and the body to stderr. API keys are redacted.

```bash
ant --debug beta:agents create \
  --name "Baking Coach" --model '{id: claude-opus-5-6}' <<'YAML'
system: "@./prompts/coach.txt"
YAML
```

The quoted `@` path is a file reference, which the CLI replaces with the file's contents. The request body in the trace reveals what `system` held when it went out, and the response's headers and body show what the Claude API returned. Agents are a beta resource.